**Q: People keep telling me I need "embeddings" for the app I'm building with Claude. What are they, and what would I use them for?**

A text embedding is a numerical representation of a piece of text. Once two passages have been turned into embeddings, you can measure their semantic similarity, meaning how close they are in what they say. Typical tasks are search (find stored text similar to a query), recommendations (find items similar to one a user liked), and anomaly detection (find text unlike the rest).

Here is an example with the `voyageai` Python package from Voyage AI, a third-party embeddings provider. The client reads your key from the `VOYAGE_API_KEY` environment variable:

```python
import voyageai

vo = voyageai.Client()
result = vo.embed(["Sample text 1", "Sample text 2"], model="voyage-4", input_type="document")
print(result.embeddings[0])
```

In this call, each text comes back as a vector of 1024 floating-point numbers.